**Helpers (Zoom Video SDK for React Native)**

"Helpers" is one of three areas in the React Native module map of the Zoom plugin, a partner-built Claude plugin in Anthropic's knowledge-work-plugins repository. The map lists five groups of helpers in the Zoom Video SDK for React Native. The first group covers session and user, and the second covers audio, video and share. Chat and the command channel form the third. Recording, live stream and live transcription make up the fourth, and the fifth gathers the phone, CRC, annotation and subsession helpers.